A newsroom's fact-checking tool has a main Claude API agent that hands each claim to a subagent, a separate request with its own context that returns only its finding. The developer copied the main agent's model and effort setting into every subagent, including those that merely confirm a date.

That copy isn't required. The subagents' model and effort are a separate choice from the main agent's, and they should be matched to the subtask. Confirming a date and weighing conflicting accounts may call for different settings.

The way to judge a choice is on the whole task: the seconds, quality and cost of the finished fact-check, rather than the subagent's own numbers. A subagent that looks fast and cheap in isolation counts as a gain only if the complete task's results show it.